External Storage setup requests in the Admin API, which configure customer-owned storage, return an error unless the organization has access to Enterprise Frontier Safeguards (beta) and the request sends the beta header. A request made with an access token also needs the `org:admin` scope on that token. The attach and detach requests react differently to a missing header: their error says `inference_data_privacy` isn't a valid field. Should that message appear while access and the header are both in place, contact your Anthropic account team.